**Checking when directory sync was activated**

The activation of directory sync for an organization has its own entry in Anthropic's Compliance API activity feed, distinct from the activities that track directory resync runs (such as `org_directory_resync_started`). That entry has the type `org_directory_sync_activated`. Filtering on it with the `activity_types[]` query parameter returns only the activation events.

```
GET /v1/compliance/activities?activity_types[]=org_directory_sync_activated
```